**Q: `claude` quits immediately with `Administrator policy requires a Cloud gateway sign-in on this machine`. I never even get a chance to log in. How do I get past it?**

A leftover API credential is conflicting with your administrator's requirement to use the Claude apps gateway. Clear every one of these that applies:

- `ANTHROPIC_API_KEY` or `ANTHROPIC_AUTH_TOKEN` in your environment: unset the variable.
- An `apiKeyHelper` entry in your Claude Code settings: remove it.
- An API key saved from an earlier Claude Console login: run `claude auth logout`.

Afterward, a session that picks a cloud provider through a `CLAUDE_CODE_USE_*` variable starts without any sign-in. In every other case, start `claude` and sign in with `/login`.